The "Blocked by a spend limit" section of Organization settings > Usage in Claude Enterprise opens with three metrics on usage-based plans. "Blocked right now" counts users currently locked out because they reached a spend limit, and clicking it shows who they are. "Near their limit" counts users approaching their limit. "Member-days lost this month" totals the days of blocked usage across the organization this month, compared to the same day last month.